**Decision guide: what the Claude Code auto mode change means for a given setup**

Anthropic announced in the Claude changelog that auto mode becomes the default for new Claude Code sessions on Pro, Max, and Team plans from August 14. Four questions sort out how a particular user is affected.

**1. Is Claude Code used through Claude Enterprise, the Claude API, Claude Platform on AWS, Amazon Bedrock, Google Cloud, or Microsoft Foundry?** On each of these, auto mode stays opt-in, and the new default does not apply.

**2. Does an Enterprise organization want auto mode as its default anyway?** On Claude Enterprise, an admin can arrange this. Managed settings let Enterprise admins make auto mode the default.

**3. On Pro, Max, or Team, is a default mode already set?** There are two outcomes. With a pinned default, nothing changes. With a different default that the user chose personally, a prompt may appear, one time only, asking whether the user would like to switch.

**4. On Pro, Max, or Team, is the classifier's token use billed?** Auto mode has a classifier that consumes a small number of additional tokens per tool call. Anthropic stopped charging Claude Code users on Pro, Max, and Team plans for this overhead as of August 7. The statement about charges names those three plans, the same three that receive the new default a week later.